**Q: Is there a template library for Claude Managed Agents workflows, or do I code the orchestration myself? My job won't fit in a single conversation.**

You describe the work, and the agent that your session runs writes the workflow for it. With dynamic workflows in Claude Managed Agents (beta), a workflow is a program that runs other agents, collects what each returns, and combines the results. This lets the agent take on a task that is too large for one conversation, such as a review of hundreds of documents. Each workflow that the agent writes has its own phases (named stages) and its own agents, so don't expect every workflow to share one layout.